A genealogy app offers a "quick look" and a "deep dive" button for reconciling conflicting birth records. Behind the buttons, the OpenAI SDK code changes `reasoning_effort`. After the developer points the client at Claude, the buttons stop making any difference to the request's handling.

Anthropic's OpenAI SDK compatibility layer ignores `reasoning_effort`. Thinking is controlled another way, depending on the model. Claude 5 and later models and Claude Mythos Preview have it on by default, with the `thinking` field omitted. Other models, such as Claude Sonnet 4.6, take a `thinking` object of type `enabled`, passed in Python like this:

```python
extra_body={"thinking": {"type": "enabled", "budget_tokens": 2000}}
```

The budget must be at least 1,024 and below `max_tokens` or `max_completion_tokens`. Trying `{"type": "adaptive"}` as a substitute fails, since the layer answers it with a 400 error.